**Trusted sites without a prompt, all others with one**

Farid sets Claude Code policy for an engineering department. He wants Claude to ask before fetching web pages in general, but to read a short list of approved documentation sites freely. With a rule that makes Claude ask about fetches, engineers grumble about confirming the same approved sites over and over.

The setting for this is `permissions.webFetchAllowRulesSkipAsk`. Claude Code 2.1.345 (December 10, 2026) added it to managed settings, the configuration that administrators control for an organization. With it, Claude fetches the sites that are allowed without asking, even if a rule makes it ask about all others.

Farid keeps his allow rules for the documentation sites, keeps the broad ask rule, and adds `permissions.webFetchAllowRulesSkipAsk` to managed settings. On version 2.1.345 or later, approved sites load without a prompt and other sites still trigger one.